**Q: What did Claude Code 2.1.97 change about what I see on screen? I heard there's a condensed view.**

That condensed view is the focus view. Claude Code 2.1.97 added a toggle for it on `Ctrl+O`, in `NO_FLICKER` mode. Focus view shows three things: the prompt, a one-line tool summary with edit diffstats (short counts of what an edit changed), and the final response. The toggle was added for `NO_FLICKER` mode specifically. The same release also added syntax highlighting for Cedar policy files, which use the extensions `.cedar` and `.cedarpolicy`.